Revax is an AI tax research assistant built for accountants and professional tax advisers. It appears in the Claude marketplace as an MCP for Revax's tax research platform, and the listing carries an "Add to Claude" option so that the MCP can be added to Claude. The intended users are people who work on tax professionally.